Turning plugins and skills off for a whole Claude organization also affects members who created or uploaded plugins: they can't hand those plugins to teammates. On a Team or Enterprise plan, the fix belongs to an Owner, who has to switch plugins and skills back on. The sign a member sees in claude.ai or the desktop app while both are off is a plugin of their own with no **Share** option.